**Making Claude remember something for the very next chat**

Suppose a user wants a working preference to take effect in their next conversation, sooner than the daily synthesis of chat history would run. In Claude's legacy memory experience, still present in a few Team and Enterprise organizations, it is enough to state the preference in the current chat and ask Claude to remember it. Claude writes it in directly, and it applies starting with the following conversation. What the user has edited is their memory summary.